**The startup guard has no effect on Bedrock sessions**

Oluwaseun, a cloud architect, routes his runners' model requests through Bedrock. He added a setting meant to stop sessions that can't download the company's central rules, yet no session is ever held back.

That is expected in Claude Code self-hosted environments (public beta on Team and Enterprise plans), where a runner process executes cloud sessions on your own infrastructure. The `forceRemoteSettingsRefresh` key stops a session only when its fetch of server-managed settings from Anthropic's API fails. Sessions that send model requests to Bedrock or Agent Platform don't make that fetch at all, so they start whether or not the key is set.

To enforce rules on these sessions, Oluwaseun writes them into the `managed-settings.json` in his runner image, which sessions read from the standard system path.